Grabbing the first element of a Claude reply and reading its text works in PHP only if that element happens to be a `TextBlock`. Otherwise the Anthropic PHP SDK code throws. The `$message->content` array is polymorphic, meaning its entries can be `TextBlock`, `ToolUseBlock` or `ThinkingBlock` objects, and extended thinking can put a `ThinkingBlock` at the front. The safeguard is the check `$block->type === 'text'`:

```php
// Risky: $message->content[0]->text

foreach ($message->content as $block) {
    if ($block->type === 'text') {
        echo $block->text;
        break;
    }
}
```